**Q: I switched from IAM user keys to SSO. Does my cURL script for Claude Platform on AWS need changing?**

It needs one more header. SSO gives you temporary credentials, and cURL requests to Claude Platform on AWS that use temporary credentials must include `x-amz-security-token`. The same rule covers credentials from IAM roles and STS. Your old setup worked without it because long-term IAM user credentials don't use the header, and you should leave it out if you ever switch back.

This is only a chore for hand-built requests. The SDK clients for Claude Platform on AWS, such as `AnthropicAWS` in Python, handle the header automatically based on where the credentials come from.